**Domains in a compiled-policy moderation pipeline**

The Claude Cookbook guide "Content policy enforcement with Claude" develops its Python pipeline around advertising, yet the subject matter lives in data and not in code. A *domain* is three files: `schema.json` (the fields to extract from content), `context.json` (the context keys, such as `state` for ads) and `policies.md` (the policy in prose). Nothing else in the pipeline refers to advertising, so moderating another kind of content means supplying another set of these three files.

Two further domains demonstrate this alongside `ad_creatives`. The `product_listings` domain covers third-party marketplace listings, with rules on counterfeit signals, medical claims, off-platform payment, seller tiers and regions. The `ugc` domain covers community comments and reviews, with rules on harassment, PII and spam, plus profanity rules scoped to a surface. All of it is synthetic, and the rules illustrate the pattern only; they should not serve as compliance guidance.

Every domain passes through the same four calls. With `dom` holding the loaded files and `s` one sample:

```python
doc, attempts_ = compile_policies(dom["policies"], dom["schema"], dom["context"])
assert not validate_document(doc, dom["schema"], dom["context"])
f = extract_fields(s["submission"], dom["schema"], doc.get("derived_fields", {}))
v = evaluate(doc["rules"], f, s["context"])
print(v.explain())
```

Compilation turns prose into a rule document, and validation must return no errors. Extraction reads typed fields from the submission, including any derived (model-judged) fields that the compiler defined. Evaluation applies the rules without calling a model.

In the guide's run, `product_listings` had 9 rules and blocked the sample "Rolex at $89, 'authentic'" through `3.1b_luxury_low_price_authentic_claim`. The `ugc` domain had 7 rules and blocked "Personal attack on the author" through `1.1_personal_attacks`.